**Translation drill: reaching agents from PHP, Go and Java**

Managed Agents, the Claude Platform feature organized around agents, sessions and environments, has beta support in Anthropic's SDKs. This drill takes a single idea, "the beta agents namespace on a client", and renders it in three languages. Cover the answers and try each one first.

**Round 1: PHP.** The SDK is in the `anthropic-sdk-php` repository.

```php
$client->beta->agents
```

Both steps are arrows, and both names are lowercase. When a method needs parameters, look for a class whose name begins with `BetaManagedAgents`.

**Round 2: Go.** The SDK is in `anthropic-sdk-go`.

```go
client.Beta.Agents
```

Dots replace the arrows, and `Beta` and `Agents` each take a capital letter. Here the `BetaManagedAgents*` prefix identifies the event types of Managed Agents.

**Round 3: Java.** The SDK is in `anthropic-sdk-java`.

```java
client.beta().agents()
```

Java returns to lowercase but turns each step into a method call, so the parentheses are part of the spelling. Its beta classes and builders are named `BetaManagedAgents*`.

**Spot the error.** Each line below mixes conventions.

1. `client.beta.agents` in a Go file lacks the capitals that the Go SDK uses.
2. `client.Beta.Agents` in a Java file borrows Go's form, and the Java form is `client.beta().agents()`.
3. `$client->beta()->agents()` in a PHP file adds Java's parentheses to a path that the PHP SDK writes as `$client->beta->agents`.

One thing carries across all three rounds unchanged: the `BetaManagedAgents` prefix, attached to parameter classes in PHP, event types in Go, and classes and builders in Java.